**Why re-adding an unproven domain name logs a removal first**

If an organization fails to prove a domain name within the time allowed and then adds that name again, the Compliance API feed (`GET /v1/compliance/activities`) gains two records, because the name is removed and added anew. The later record is `claude_directory_domain_added`. The earlier one has the type also used when an organization simply removes a name it had added: `claude_directory_domain_removed`, whose `domain` field holds the name. Email domains of the organization are a separate matter.